A genealogy research assistant on `claude-opus-5-5` holds very long Messages API conversations about family trees. Its developer sees the prompt cache stop hitting after two kinds of change: adding a census-lookup function to the request, and appending a sentence to the system prompt.

Both misses come from the order of the cached prefix, the unchanged opening part of a prompt that later requests read from cache. The `tools` array comes first, so any edit to it invalidates the cache for the entire conversation. The top-level `system` field precedes every message, so changing it invalidates everything after it.

The fix is to leave both alone. New instructions go into `messages` as mid-conversation system messages (`{"role": "system"}`). Tool availability changes through mid-conversation tool changes, a beta feature that uses `tool_addition` and `tool_removal` blocks and requires the `inline-tools-2026-09-15` or `mid-conversation-tool-changes-2026-07-01` beta header.